**Code review: a Python request builder that breaks preserved thinking**

This function prepares each Claude API request for an assistant on Claude Fable 5.1, which verifies a replayed `thinking` block only if the conversation before it is unchanged. The `render_*` and `load_*` helpers belong to the application.

```python
def build(session):
    system = render_prompt(now(), session.cwd, load_memory())
    messages = session.messages
    messages[0] = render_context(load_environment())
    return system, messages[-20:]
```

**The `system` line.** Rebuilding the prompt from the time, cwd and memory on every request produces `system_rerendered` (kind `system_changed`). Render it once, save the bytes with the conversation, and resend them. Per-session facts such as the cwd go into the first turn, and later changes go out as appended `role: "system"` messages on models that accept them.

**The memory.** Its placement depends on trust. A system message suits a file only when you alone control it. A user message can carry a file that your user expects Claude to follow. A file or stored memory that the user would not expect Claude to trust goes only in a `tool_result` block, from its first version onward.

**The `messages[0]` assignment.** Regenerating the opening user message from live state yields `first_message_rewritten`, with kind `blocks_modified` or `blocks_removed`, often with `system` listed in `sections`. State the context once, freeze it, and append a message describing each later delta. Moving text out of that message in a running conversation is the same break, so cleanup needs care.

**The slice.** Once the history exceeds 20 messages, `messages[-20:]` discards the oldest turns whole, which is `rolling_truncation` (kind `blocks_removed`). No client-side form preserves the thinking unless you use on-demand compaction under the `compact-2026-09-04` beta, and then the window has to summarize what it removes.